**A 5-minute, single-use value in the redirect**

After a user approves your app in Sign in with Claude (beta), a clock is running: one value in the redirect expires after 5 minutes, and it works only once. For that reason the back end trades it at the token endpoint the moment it has finished checking the callback's `state`, `iss` and `error` parameters. An approved redirect looks like this, and the short-lived value is the `code` parameter:

```text
https://app.example.com/claude/callback?code=AUTH_CODE&iss=https%3A%2F%2Fidentity.anthropic.com%2Fusers&state=RANDOM_STATE
```